**Troubleshooting session persistence in a hosted Claude Agent SDK agent**

These entries concern the Python research agent from the Claude Cookbook's hosting notebook, served by its `server.py`.

**A conversation can't be continued after the container is replaced.**
`server.py` supports long-running and hybrid sessions, in which a process holds or rehydrates conversation state across turns, through `resume=` plus a volume at `/data`. The Docker server (tier 1b), Modal (tier 2) and Kubernetes (tier 3) all serve this shape; they vary only in who keeps the process alive and how callers get to it. Check that something is mounted at `/data`. The check matters after porting `hosting/Dockerfile` to Fly Machines, E2B, Daytona, Cloudflare Containers or Vercel Sandbox. Each of those takes a different deploy command, exposes port 8000 and gives you a URL, but persistence still requires your mount.

**The volume worked on one host, and the deployment now spans several.**
A `/data` volume is adequate for single-host deployments and for Modal. Multi-host production calls for a `SessionStore` adapter, which mirrors transcripts to shared storage. S3, Postgres and Redis are examples.

**`mirror_error` appears, yet the agent keeps answering.**
That is the intended behavior. When the `SessionStore` fails to mirror a transcript, the failure emits `mirror_error` and the agent is not interrupted. Treat the event as a sign that the shared copy did not get that write.

**Transcripts are still written locally after adding a `SessionStore`.**
`SessionStore` is a mirror and does not replace local storage. The write to local disk always happens first.